The Production Lens lesson, part of Claude Academy's AI Fluency for Creative Work course, describes where effort goes when AI is used in creative work. AI shifts effort from execution to direction. Direction, in turn, depends on two things: knowing what you want and recognizing quality. Effort is one of the lesson's three production constraints, alongside Time and Resources.